Some agents in a multiagent Claude Managed Agents (beta) session pick up per-session changes and others ignore them, and the dividing line is how each one is referenced. An agent listed in the roster by its ID always keeps its own as-created configuration. The coordinator is different, as is any copy of it declared as `{type: "self"}`: both take the values passed through `agent_with_overrides` at session creation. An overridden system prompt, for example, affects the coordinator and its self copies but no ID-referenced roster agent.